Before a quarterly review, a sales director wants the number her AI assistant reports to match the dashboard everyone else will be looking at.

Anthropic's analytics stack handles this with a semantic layer, which holds the compiled metric and dimension definitions. According to the data team's June 3, 2026 article "How Anthropic enables self-service data analytics with Claude," if a question maps cleanly to a defined metric, the agent calls a function and gets one number, the same number every other surface in the company produces.

Using it first is not optional for Anthropic's internal analytics agents. They are structurally required, by skill instruction, to use the semantic layer first. A skill, in Claude Code, is a folder of markdown the agent reads on demand.